**Q: I'm about to open my first Shopify store and I've heard Sidekick is really just an analytics tool for established sellers. So it's not much use to a beginner like me?**

That impression is mistaken. Analytics is one of the jobs of Sidekick, Shopify's Claude-powered commerce assistant: according to Anthropic's Shopify case study, it translates natural language into complex queries in ShopifyQL, Shopify's query language, and combines multiple data sources for contextual insights. The same case study lists a job aimed at beginners, though. Sidekick guides new merchants from store setup, through SEO (search engine optimization), to their first sale. Shopify built the assistant for merchants of all sizes.